**Q: I assumed an AI model remembers everything I've ever told it and reads every page of a long file equally closely. Lately it seems to forget things. What's going on?**

Both assumptions are off, according to Claude Academy's course "AI capabilities and limitations". The course describes the context window as a model's working memory: everything it can pay attention to right now, and nothing else. It is a hard-edged limit, and the course covers three related points. Content can quietly fall off the edge of the window. Attention isn't uniform across a long document, so not every part gets equal weight. A fresh session also doesn't remember the last one. The course's Working Memory section explains these in two lessons.